`openssl req -x509` creates the dedicated certificate authority (CA) when you replace a CA that you supplied with its key to a Claude Enterprise MCP tunnel. Run it with OpenSSL 3 in a new, empty directory, under `umask 077`. It writes `ca.key` and `ca.crt` using the `secp384r1` curve, `-sha384` and a validity of 1825 days, with the common name `MCP Tunnel CA`.

```bash
(umask 077; openssl req -x509 -newkey ec -pkeyopt ec_paramgen_curve:secp384r1 \
  -pkeyopt ec_param_enc:named_curve -nodes -sha384 -days 1825 -keyout ca.key -out ca.crt \
  -config <(printf '%s\n' '[req]' prompt=no distinguished_name=dn x509_extensions=ca \
    '[dn]' 'CN=MCP Tunnel CA' '[ca]' basicConstraints=critical,CA:TRUE,pathlen:0 \
    keyUsage=critical,keyCertSign,cRLSign subjectKeyIdentifier=hash))
```